Some rounds of tuning a Claude-powered ski-resort concierge need investigation and some don't. Last round's result pointed straight at a missing rule about lift hours; the round before, nobody knew why answers failed.

Eval hill-climbing handles the two situations differently. When the next change is already clear, because the user named a specific fix or the last result points directly at one, the analyzer step is skipped and `vN/change.md`, the round's change record, is written directly. That fits the lift-hours rule. Otherwise the session spawns one fresh analyzer subagent through the Claude Code Task tool. The analyzer reads transcripts from the train split, the cases open for inspection, and proposes a change with a rationale. A new subagent is used every round, which keeps the outer session from accumulating transcript content in its own context.